Trying out a prompt for Claude can be done right in a web browser. A developer who wants to compare two wordings of an instruction, for instance, can craft each one and test it there before settling on a version for an application built on the Claude API. The tool Anthropic provides for this browser-based prompt work is the Claude Console, found at platform.claude.com.